The xlsx skill in the excel-demo of anthropics/claude-agent-sdk-demos includes a list of common formula pitfalls. It says to check for null values with `pd.notna()`, notes that fiscal-year (FY) data is often in columns 50+, and asks for a search of all matches rather than only the first. Denominators should be checked before dividing, and cross-sheet references should use the `Sheet1!A1` format. The skill's testing strategy is to try formulas on 2-3 cells first, verify that all referenced cells exist, and test zero, negative and very large values.